Fail or bill the named customer: those are the two results that a properly guarded Claude API request can have if an API key is sent where a customer's OAuth access token was intended. This matters in Linked billing, a Claude Platform OAuth beta feature, whenever `ANTHROPIC_API_KEY` could reach the process that uses the token. To get that behavior, every request from the process sets `bill_to: "user_profile"` in `billing_policy`, identifies the customer in the `anthropic-user-profile-id` header, and includes the beta header `user-profiles-billing-2026-10-01`.